**What's actually inside a Claude skill? I assumed it had to be code.**

Code is optional. A skill is a set of written instructions for Claude, and it can also include scripts and reference files if you want them. A skill made of only instructions, such as your steps, a format, or a checklist, is still a skill. Claude loads a skill when the task you give it calls for that skill. For example, with a skill that describes your weekly report, Claude reads the instructions when you ask for that report. You add skills in claude.ai or the Claude desktop app from **Customize** in the sidebar, or **Plugins** if the sidebar shows that instead.